**Q: I wrote my CLAUDE.md and a pile of skills ages ago, and I suspect the prompting style is dated. Is there anything in Claude Code that can check them, or do I have to reread everything by hand?**

There is a built-in audit. Claude Code 2.1.283 (September 25, 2026) added `/doctor prompt-audit`, which goes through your CLAUDE.md files, skills, agents and commands and looks for prompting patterns written for older models. Type either form in a session:

```
/doctor prompt-audit
/checkup prompt-audit
```

Both run the same audit. That release also improved `prompt-audit` on Claude Code configuration: stale paths, stale commands and contradicting instruction files were moved to the top of the report, and thinking keywords that Claude Code documents are kept.